**`message_delta`: late updates to the final `Message`**

`message_delta` events report top-level changes to the `Message` object that a Claude Messages API stream is building, for instance the `stop_reason` becoming `"end_turn"`. A stream contains one or more of them, after the content blocks and before `message_stop`. Each token count in their `usage` field is cumulative, a running total, so adding the counts from several events inflates the result.

```sse
event: message_delta
data: {"type": "message_delta", "delta": {"stop_reason": "end_turn", "stop_sequence":null}, "usage": {"output_tokens": 15}}
```